**Q: If I restart the Docker container running my Agent SDK research agent, do my users lose their conversations?**

Not with the docker-compose setup in the Claude Cookbook's "Hosting your agent" notebook. It mounts `./sessions` at `/data`, where the Python Claude Agent SDK transcripts and the server's session ID map are stored. The volume mount keeps `/data` through a restart, so a follow-up to the same session still has the earlier turns:

```bash
cd hosting/docker && docker compose restart && sleep 3
curl -N -s -X POST http://localhost:8000/sessions/demo-1/messages \
  -H 'Content-Type: application/json' \
  -d '{"prompt":"Summarize what we have discussed so far."}'
```

In the notebook's run on `claude-sonnet-4-6`, the agent answered with a summary covering both turns from before the restart. The survival depends on that volume mount and on reusing the same path ID, here `demo-1`.